**Q: Must I set up a Claude organization somewhere else before clicking the link that our vendor sent? We don't have one.**

No. The vendor's link, which opens Anthropic's Verification Portal, works as a starting point even without an existing organization. Open it, create an organization, and select **Company or organization**. An individual account can't apply, and you need a sign-in with a work email address on your company's domain.

Check first that your company really has none, because a company that already has a Claude organization signs in to it after opening the link. From there, both cases continue the same way: click **Link profile**, then open **Enterprise Frontier Safeguards** (in beta) and begin the application. The link lasts about an hour, so have a fresh one.